**I have a JPEG on my laptop. What do I do to it in Python before it can go to the Claude API?**

Turn it into a base64 string, which is a text form of the file's bytes. The Claude Cookbook image tutorial (published March 3, 2024) does this in four steps: open the file in binary mode with `"rb"`, read the bytes, encode them with `base64.b64encode`, and call `.decode("utf-8")` to get a string.

```python
import base64

with open("../images/sunset.jpeg", "rb") as image_file:
    binary_data = image_file.read()

base_64_encoded_data = base64.b64encode(binary_data)
base64_string = base_64_encoded_data.decode("utf-8")
```

The resulting `base64_string` goes into the `data` field of the image block's `source` in your user message:

```python
{"type": "image", "source": {"type": "base64", "media_type": "image/jpeg", "data": base64_string}}
```